Claude Cowork setup covers three items: a working folder, connectors, and a permission mode. Alongside these settings come safe-working habits, which matter because Cowork acts on the person's behalf, reading and editing files and producing real outputs. Those habits include reviewing the plans that Claude makes and the outputs that it delivers.